Folding subagents into the main agent via skills and tools is a process Anthropic recommends doing one subagent at a time. The subagent's prompts become skills, and its API calls become MCP tools. The team then compares eval performance with and without that subagent and decides which version to keep. Anthropic's article "Building agents: When to fold subagents into your main agent loop" adds a caution about the comparison: examine which tasks flipped, and do not rely on the final score alone.